The release pipeline for an email triage tool links a Claude workspace to the company's Google Cloud Storage bucket, sees a success response, and switches production traffic over on the next line.

That switch comes too early. With customer-owned storage in Enterprise Frontier Safeguards (EFS, beta), which keeps Sealed Safety Data in your own bucket, an Admin API attach doesn't take effect right away. Confirm that objects arrive before sending traffic that you need stored there.

The pipeline should send test requests with no sensitive data to the workspace, confirm new objects in the bucket, and wait 10 more minutes, because Anthropic's servers don't all pick up the change at once. If another workspace already writes to this bucket, new objects prove nothing about this change, so ask the Anthropic account team before sending real traffic.